The Fable family has three versions listed for on-demand compaction on Google Cloud: Claude Fable 5.2, Claude Fable 5.1 and Claude Fable 5. This holds for Claude Models on Google Cloud whether Anthropic managed or Google managed, and the same three are listed on Microsoft Foundry (hosted on Anthropic). Microsoft Foundry (hosted on Azure) lists none of them. On-demand compaction is a beta of the Messages API that returns a conversation summary when a request sets the `compaction` parameter.